The monthly recap in Claude for iOS and Claude for Android, which shows how you have been using Claude, is reached through Settings. Tap the menu button at the top left, then tap your picture or initials at the bottom of the menu to open Settings, and finally tap "Reflect." The recap requires memory to be on and a Free, Pro, Max, or Ultra plan, and it is not available on Team or Enterprise. It is rolling out gradually, so it may not be visible yet.